**Glossary: terms in Claude usage and cost reports by project and tag**

These terms belong to Claude's usage and cost analytics API. Reporting by project and tag is in beta, with the beta header value `analytics-usage-cost-2026-08-24`.

**Classic project.** A project that bundles chats. Its ID starts with `claude_proj_`.

**Upgraded project.** The project that an upgrade of a classic project creates. It gets its own `chan_` ID, and the classic project keeps its `claude_proj_` ID, so a report can list the project twice. A `claude_project_ids` filter needs one entry for each ID. If the upgrade didn't copy the classic project's tags, `chan_` usage has no tag value for the period before a tag is set on that ID.

**Unassigned usage.** Usage that had no project when it occurred. It comes from activity before a session was added to a project, and from some sessions, such as a Cowork session started on claude.ai or a chat in Chat and Cowork unified, which brings Cowork's features into claude.ai chat. It remains in the rows with no project unless it dates from before December 15, 2026 (UTC).

**`claude_apps`.** The name that replaces `claude_project` in a tag group-by or filter when the report should include chat and session tags, as in `tags[claude_apps][cost_code][]=CC-4410`. A filter's keys and values sit in the URL and can appear in request logs.

**Parent organization's key.** A key that reports across child organizations. It gets a `400` error when it groups or filters by project tag or by chat and session tag, because each organization has its own tags. It also can't call Get Chat Project Usage or Get Project Usage.

**Child organization's Analytics API key.** The key to use for those two jobs: tag reports and project names.